**Stopping automatic plugin updates in Claude Desktop's local Code sessions**

Plugins in local Code sessions started updating on their own with Claude Desktop v7.37095.0 (2026-11-24), for marketplaces where auto-update is switched on in Claude Code. An administrator has three managed configuration keys that halt this, and a single one is sufficient, though none of them does so if Claude Code's own settings permit the updates. The value differs by key. A value of `false` is needed for `userPluginMarketplacesEnabled`, while `true` is the value for `disableNonessentialTelemetry` or `disableAutoUpdates`.